Every customer group should see about the same routing accuracy from a Claude-based ticket router, with results staying within 2–3 percent across all groups. To confirm that, a support team audits the routing decisions on a regular basis and checks them for potential biases between customer demographics. This fairness measure appears among the success criteria for routing tickets with Claude as bias mitigation.